Turning an hour-long podcast transcript into publishable show notes sounds like one job, so a developer building a tool for audio producers asked Claude to do it in a single prompt: find the topics, pull quotes, write a summary and draft social posts. The results differ in shape from episode to episode.

Prompt chaining is the consistency technique that fits. Chaining means breaking a complex task down into smaller, consistent subtasks and giving each prompt to Claude just one of them. For the podcast tool, the developer could write four prompts. The first lists the topics discussed, the second selects quotes, the third writes the summary, and the fourth drafts the posts. Every prompt then has a single purpose, which is the point of the technique: one subtask per prompt, with no prompt carrying the whole complex task.